**I assumed the offline `.deb` for Claude Desktop on 3P contains everything. Do I still need a package mirror?**

You do. The offline Linux package of Claude Desktop on third-party (3P) bundles three things: Claude Desktop, the Claude CLI binary and the VM workspace bundle. It leaves out the system packages that the app uses, and `apt` installs those from the mirror your devices already use. Check that the mirror carries these:

- **Tasks**: the QEMU and UEFI firmware packages
- **The sandbox in Code sessions**: `bubblewrap` and `socat`
- **SSH remote sessions**: `openssh-client`
- **Saved sign-ins and keys**: `gnome-keyring`, unless the device has KDE Plasma

The package spares you the connection to `downloads.claude.ai` for the CLI binary and the VM bundle, but the system dependencies above remain your mirror's job.